Sensitivity label blocking in Claude for Excel also covers workbooks with unreadable labels. The feature, available on Enterprise plans, lets an organization block Microsoft Purview sensitivity labels in Claude. With blocking turned on, if Claude cannot read a workbook's label, the Excel add-in does not work with that workbook, which is the same outcome as for a workbook whose label is blocked.